Noor manages the loyalty programme at a bookshop chain whose shopper records are held in Bloomreach Marketing. She wants to know whether Claude can retrieve information about customers from there, and which tools would be involved.

Loomi Connect is the plugin in the Claude marketplace that lets Claude work with Bloomreach Marketing and Search accounts, and its read access includes customers and events. Its customer data tools include the following:

- `get_customer_prediction_score`
- `get_customer_properties`
- `get_customer_property_schema`
- `get_customer_recommendations`
- `get_customer_schema`

How much Claude can retrieve depends on Noor's own rights in Bloomreach. Access through Loomi Connect follows her existing IAM (identity and access management) permissions, so Claude can only see what her user is already allowed to see. She connects by signing in with Bloomreach SSO, on a Bloomreach account that has Loomi Connect enabled.